**Before I can call Claude through Google's Agent Platform, I have to create an Anthropic organization, right? That's how I remember getting access to Claude.**

No. Claude Models on Google Cloud (Google managed), in which Google operates Claude models as part of Agent Platform, involves no Anthropic organization. The route to a first request is to install an SDK and then send the request, and the guide at https://platform.claude.com/docs/en/build-with-claude/claude-models-on-google-cloud/google-managed covers both steps.

The SDK is the Anthropic SDK for your language, used with its Vertex client: `AnthropicVertexClient` in C# or `Anthropic::VertexClient` in Ruby, for example. Your project also needs the Agent Platform API (`aiplatform.googleapis.com`) enabled, and you authenticate with Google Cloud credentials, including Application Default Credentials. A new Anthropic organization for your project is part of the other offering, Claude Models on Google Cloud (Anthropic managed).